**Two filtered reports, two opposite failures: one is empty, the other returns everything. Same root cause?**

Not necessarily. For project tag filters in the beta Usage and Cost Analytics API, each symptom points somewhere specific.

An empty result means either that the value's case is wrong, since values are case-sensitive (`Sales` and `sales` differ), or that the value sits on a tag key that your organization hasn't created, which matches nothing.

A result with all usage points to an empty entry on a tag key that your organization hasn't created, which matches everything.

An uncreated key can therefore produce either symptom, depending on whether the entry holds a value or is empty. Check the key in both requests, and the value's case in the empty one.